The `x-api-key` header of the Claude API is a legacy fallback for the `Authorization` header on direct HTTP requests that call Claude. It is optional, and its value is a Developer API key. Access tokens do not go in `x-api-key`. They belong in `Authorization: Bearer <token>`, which accepts an access token or a Developer API key. When `x-api-key` is set, `Authorization` is not required.